# Browser class versus computer class: a side-by-side comparison

Anthropic's Python and TypeScript SDKs each offer two beta toolset classes. The browser class lets Claude work with webpages, and the computer class lets it use a desktop through screenshots, mouse, and keyboard.

| | Browser class | Computer class |
| --- | --- | --- |
| `configs` | Yes | Yes |
| `confirm` | Yes | Yes |
| `tool_configs` (`toolConfigs`) | Yes | Yes |
| `url_policy` (`urlPolicy`) | Yes | No |
| `file_policy` (`filePolicy`) | Yes | No |
| State report | Yes | No |
| Options changeable after construction | No | No |
| Async Python class | `BetaAsyncAbstractBrowserToolset20260801` | `BetaAsyncAbstractComputerToolset20260801` |

Names in parentheses are the TypeScript spellings.

**The browser's blind spot.** The SDK calls your URL policy before each `navigate` to a URL, and it shows the policy nothing else. Requests made by a page go unseen, as do pages opened by a clicked link, a redirect, or any other route. Those have to be intercepted in the driver, the code that operates the browser.

**The computer's blind spot.** `confirm` approves or refuses each call on either class. For a computer call, its evidence is the tool and the input, without the screen. A `left_click` that sends a message looks like any other `left_click`, so choose which tools need approval from the applications Claude can reach. A driver implementing `type`, `key`, or `hold_key` must have a `confirm`, or the constructor raises a configuration error, unless `configs` turns those tools off.

**An extra computer duty.** Image size is left to you. The SDK does no resizing of a computer toolset's images, and the Claude API rejects any image that exceeds the model's limits.